One successful test doesn't settle things for a streaming radio service whose Claude Enterprise MCP tunnel runs on several clusters. The engineer saw a `200` in one cluster's log after a playlist lookup and was about to tick off the whole deployment.

With several clusters or hosts, the `mcp-proxy` log is read on each of them, and the tool call through the connector is repeated until each one shows a new `request completed` line. The exception is a procedure that names the install to test. When the service later adds another install of the existing tunnel, the target is that install: a member keeps repeating the test in claude.ai until the new install's own `mcp-proxy` log shows `request completed` with status `200` or `202`. Each log search is run within 2 minutes of the call.